**Pointing new sessions and deployments at your own hosts**

New sessions and deployments in Claude Managed Agents (beta) can be directed to a sandbox on your infrastructure by having them reference a different environment ID. Take an agent that has run in Anthropic-managed containers so far. Its definition stays in place, and no replacement agent is needed. What you add is an environment for the self-hosted sandbox, and its ID goes into the sessions and deployments you create from then on. That environment is called `self_hosted`.